`health.check_interval` changes how often a self-hosted Claude Managed Agents server confirms with the Claude API that its credential for model calls is valid. The check applies when the Claude API is the inference provider. It happens at startup and afterwards every 60 seconds unless you change the setting. No inference runs during a check, and the request omits the three headers that carry session, agent and environment IDs on model calls.